Full, 100% adoption by the end of the month was what Sumeet Marwaha, Head of Data & Analytics at the finance platform Brex, was hoping for when Anthropic published its article about the company on October 30, 2025. At that point adoption stood at half that level, 50% across the org. The tool being adopted was Claude Code, the agentic coding solution made by Anthropic.